A mobile developer has connected his own tool server to a Claude job in GitHub Actions. His step also carries a list of permitted tools, and he needs to know whether the two can coexist and how to name the server's tool in that list.

They can coexist. In the Claude Code Base Action (`anthropics/claude-code-base-action`), the `claude_args` input accepts `--mcp-config`, which supplies the MCP server configuration, together with `--allowedTools`. The README's example looks like this:

```yaml
- uses: anthropics/claude-code-base-action@beta
  with:
    prompt: "Access the custom MCP server and use its tools"
    claude_args: |
      --mcp-config "mcp-config.json"
      --allowedTools "Bash(git:*),Read,mcp__server-name__custom_tool"
    anthropic_api_key: ${{ secrets.ANTHROPIC_API_KEY }}
```

The MCP tool is allowed under the name `mcp__server-name__custom_tool`, in which double underscores separate `mcp`, the server name and the tool name. It sits in the same comma-separated list as `Bash(git:*)` and `Read`.